**Questions and answers on the Zoom plugin's webinars reference**

*Where is the reference, and what does it cover?*
It belongs to the rest-api skill of the partner-built Zoom plugin, which lives in the anthropics/knowledge-work-plugins GitHub repository. Its subject is the set of Zoom REST API endpoints used to create and manage webinars programmatically.

*How does a developer see who has registered for a webinar?*
A call to `GET /webinars/{webinarId}/registrants` lists the registrants of the webinar identified in the path.

*How is a registrant added?*
The path stays the same and the method changes: `POST /webinars/{webinarId}/registrants` adds a registrant.

*Which fields does the example body for creating a webinar contain?*
At the top level it has `topic`, `type`, `start_time` and `duration`, together with a `settings` object. Every value in the example is sample data. The `start_time` field is a timestamp in the form "2024-01-15T10:00:00Z".

*Where do the video and registration fields go in that example?*
They are nested inside `settings` rather than placed at the top level. The object holds `host_video`, `panelists_video` and `registration_type`:

```json
"settings": {
  "host_video": true,
  "panelists_video": true,
  "registration_type": 1
}
```

*What values can identify the kind of webinar?*
The reference lists three webinar type values. A single webinar is 5, a recurring webinar without a fixed time or schedule is 6, and a recurring webinar with a fixed time and a schedule is 9.